**Two questions people ask about a moderation decision**

Was this post treated like comparable posts, and why was it moderated? A platform that must answer both needs uniform application of its guidelines and clear explanations for users or regulators. Claude fits these requirements. Its advanced reasoning applies complex guidelines uniformly, lowering the risk of biased or inconsistent outcomes, and it can write detailed, coherent justifications that help build trust and ensure accountability.